A 400 error from the Claude API on a request to `claude-opus-5-6` can come from data retention and not from the prompt. Unless the organization is eligible for zero data retention with this model, 30-day retention has to be in place for Claude Opus 5.6. Organizations on a cloud platform, along with those already using zero data retention, are advised to look up the model-specific data retention requirements before adopting Claude Opus 5.6.